Skipping activation, or sending an `external_storage_id` that matches no External Storage record in your organization, causes the same failure when you attach an Amazon S3 bucket to a workspace through the Claude Admin API for Enterprise Frontier Safeguards (beta). An External Storage is Anthropic's record of your bucket, not the bucket itself. Once the bucket is activated or the ID is fixed, the attach can be sent again. The code for this failure is `storage_not_attachable`. Read its `message` too, since any other stated reason is a matter for your Anthropic account team.